An online shop's support lead has an order list rendered inside the Claude conversation. Clicking an order should load its details from the company's own backend, but the browser request from the panel fails every time.

The panel is an MCP app widget running in a sandboxed iframe, where a `fetch()` to your own API fails because cross-origin requests are blocked. The `apps-sdk-messages.md` reference in the `build-mcp-app` skill (mcp-server-dev plugin, anthropics/claude-plugins-official) says to route the request through `app.callServerTool()` instead. That method calls a tool on the MCP server directly, bypassing Claude, and returns the tool result:

```js
const result = await app.callServerTool({
  name: "fetch_order_details",
  arguments: { orderId: "1234" },
});
```

It is meant for data fetches that don't need Claude's reasoning, such as pagination, detail lookups and refreshes.